A warehouse shift supervisor has worked out, in conversation with Claude, the steps new hires should follow when a damaged pallet arrives. Written as paragraphs, the branching decisions are hard to follow, and he wants boxes and arrows instead.

According to its Claude marketplace listing, Goodnotes generates structured diagrams from Mermaid syntax, the notation from which the diagram is built. The listing names flowcharts, mindmaps and timelines among the diagram types. The supervisor's branching procedure suits a flowchart, while a training schedule could become a timeline and a brainstorm of safety topics a mindmap. The listed tool named for this job is `generate_mermaid_diagram`. He can get it through the "Add to Claude" link on the Goodnotes listing, and the listing says flowcharts can then be refined and shared in the Goodnotes app.